Risk & Scenario Analysis is a part of the portfolio-rebalance-review drift-analysis template, in Anthropic's Claude for Financial Advisors plugin, that is included only when the analytics pass ran. The template's rule is that a read that did not happen is omitted, never "pending". Each figure shown is the analytics platform's own, quoted and not recomputed, and it is paired with the reference that the Data Note names earlier in the document.